`server/discover` is a method in the Model Context Protocol (MCP) specification version 2026-07-28. A client sends it to a server to learn three things: which protocol versions the server supports, which capabilities it offers (such as tools, resources and prompts), and the server's identity, meaning the name and version of its software. The client can make this query before it sends any other request to that server, so the information is available at the very start of the interaction.